**Am I right that the stakeholder-summary skill won't trim a contract clause down when quoting it?**

Correct. The skill, in the commercial-legal plugin of Anthropic's claude-for-legal repository, requires quoting the full conditional sentence wherever a clause appears: in the summary, in the paragraph on the catch, or in the action checklist. Its example is a clause reading "Except as expressly provided in the Order Form, renewal of promotional or one-time priced subscriptions resets to list price." Cut down to "renewal resets to list price," it means something different. The shortened version drops the condition and so misrepresents what the term does, which is why the skill forbids truncated quotes.